**When a support answer from Claude looks off, I can't tell whether it picked the wrong article or the article itself is stale. Can the reply carry that information?**

It can if you give Claude a reply template with a slot for the entry it used. After the knowledge base entries in your prompt, add the format from Anthropic's IT support example:

```text
Respond in this format:

<response>
  <kb_entry>Knowledge base entry used</kb_entry>
  <answer>Your response</answer>
</response>
```

The `<kb_entry>` tag names the article, `<answer>` holds the text for the user, and `<response>` wraps the pair. In the sample replies from that example, the tag contains the entry's ID and title, such as `1: Reset Active Directory password` or `2: Connect to VPN`. Comparing the answer with the named entry shows you where to look.